**Q: I've shipped WinForms apps for years and I'm now moving to WPF. I take it the Zoom Video SDK is integrated exactly the same way in both?**

Not exactly. The video-sdk/windows skill in the partner-built Zoom plugin, from Anthropic's knowledge-work-plugins repository, gives each Windows UI framework its own approach to the Zoom Video SDK for Windows. WinForms and WPF both go through a C++/CLI wrapper, the layer that connects a native C++ library to .NET, but WinForms pairs it with raw data and WPF pairs it with BitmapSource. Win32 has no wrapper in its approach and uses the SDK directly with the Canvas API.

| Framework | Approach |
|---|---|
| Win32 | Direct SDK + Canvas API |
| WinForms | C++/CLI wrapper + Raw Data |
| WPF | C++/CLI wrapper + BitmapSource |

All three guides are in `examples/dotnet-winforms/README.md`.